**Design note: planning a survival analysis with the Owkin connector in Claude**

**Goal.** Test whether a marker measured on H&E slides has prognostic value. The Owkin connector gives Claude access to Pathology Explorer, an Owkin AI agent that detects cell types automatically in pathology images, analyzes tumor micro-environments spatially, and supports hypothesis validation through cohort-level survival analysis. It is for Research Use Only.

**Method.** Claude performs the survival analysis by splitting patients on a feature, such as a specific cell density or a spatial score. The hypothesis is stated in plain language:

```
Is the density of plasmocytes associated with overall survival in bladder carcinoma?
```

**Choosing the feature.** Beyond cell densities, two slide-level measures describe spatial organization. `tils_diffusivity` is a metric for how diffuse tumor-infiltrating lymphocytes are on the slide. `average_co_occurrence_{cell_type}_{cell_type2}_rad_20.0um` averages the co-occurrence of nuclei from two cell types within a radius of 20 micrometers. The co-occurrence feature is provided for a selection of biologically relevant cell-cell interactions, so the design should confirm that the pair of interest is included.

**Choosing the cohort.** Features are available on these 26 TCGA cohorts:

```
TCGA_ACC   TCGA_BLCA  TCGA_BRCA  TCGA_CESC  TCGA_CHOL  TCGA_COAD
TCGA_DLBC  TCGA_ESCA  TCGA_HNSC  TCGA_KICH  TCGA_KIRC  TCGA_KIRP
TCGA_LIHC  TCGA_LUAD  TCGA_LUSC  TCGA_MESO  TCGA_OV    TCGA_PAAD
TCGA_PRAD  TCGA_READ  TCGA_SARC  TCGA_STAD  TCGA_THCA  TCGA_THYM
TCGA_UCEC  TCGA_UCS
```

A complete plan names one feature for the patient split and one cohort from this list before the question is put to Claude.